Anthropic's standard BAA (Business Associate Agreement) is executed in the Claude Console to enable HIPAA readiness for the Claude API. You download the BAA and the HIPAA Implementation Guide, then accept the agreement as an authorized legal representative of your organization. Each step unlocks after the prior document is downloaded. The enablement is bound to the exact BAA version that you downloaded, and it is permanent, so an administrator can't disable it. Controls can take up to an hour to apply after acceptance.